While drafting slides for a departmental seminar, a doctoral candidate writes that her analysis used "an official, guaranteed integration" and then pauses to check whether that is true. It is not, according to the disclaimer of the nextflow-development skill, the part of Anthropic's bio-research plugin that runs the nf-core rnaseq, sarek and atacseq pipelines.

The disclaimer makes three statements that bear on her slide. Anthropic does not guarantee the accuracy of bioinformatics outputs. Users should follow standard practices for validating computational analyses. The integration is also not officially endorsed by or affiliated with the nf-core community. She should therefore drop both "official" and "guaranteed" from the slide, avoid suggesting that the nf-core community backs the integration, and validate her results by the standard practices before presenting them.